AppleScript is how the Claude Code iMessage plugin sends messages through Messages.app, and it sets the bounds of the plugin's delivery options. It can send a message, but it cannot tapback, edit or thread-reply, because those actions require private API. The delivery configuration is limited accordingly, and this channel has neither an `ackReaction` setting nor a `replyToMode` setting.